On Monday, Claude stopped answering in the scheduling channel of a moving company's Slack. The developer on call wants to know two things: why, and who did it.

Those questions go to different tools. The "why" is a case for auditing settings through the Claude Tag API, a beta limited to Claude Enterprise organizations. Reading the channel with `include_inherited` set to `true` returns the settings that apply there and, in `sources`, the level each one comes from. The same kind of audit suits two other jobs: locating where access to a sensitive system is attached, and reporting how Claude is configured in every channel.

The "who" is not an audit question. To learn which person changed a setting, the developer turns to Claude Tag Activity Feed events.